# Worked example: relabeling a vault credential on Google Cloud (Anthropic managed)

A developer wants a credential stored in a vault to be called "Example credential" and tagged `environment: production`. Her team uses Google Cloud (Anthropic managed), so she calls the beta Update a Credential endpoint through `claude.googleapis.com`.

**Assembling the address.** She builds it from left to right. After `https://claude.googleapis.com/v1` come `projects/` with her project, `locations/global`, and `workspaces/` with her workspace ID. Next is `/invoke`, and only then the ordinary Claude API path, `/v1/vaults/$VAULT_ID/credentials/$CREDENTIAL_ID`. The segment `v1` therefore occurs twice in the finished URL.

**Choosing the token.** The `Authorization: Bearer` header does not carry an Anthropic API key here. It carries a Google access token from application default credentials, which the shell obtains by running `gcloud auth application-default print-access-token`.

**Sending the request.**

```bash
curl https://claude.googleapis.com/v1/projects/$ANTHROPIC_GOOGLE_CLOUD_PROJECT/locations/global/workspaces/$ANTHROPIC_GOOGLE_CLOUD_WORKSPACE_ID/invoke/v1/vaults/$VAULT_ID/credentials/$CREDENTIAL_ID \
    -H 'Content-Type: application/json' \
    -H 'anthropic-version: 2026-10-21' \
    -H 'anthropic-beta: managed-agents-2026-04-01' \
    -H "Authorization: Bearer $(gcloud auth application-default print-access-token)" \
    -d '{
          "display_name": "Example credential",
          "metadata": {
            "environment": "production"
          }
        }'
```

The body holds only `display_name` and `metadata`. She omits `auth`, which is an optional parameter, because she is not changing authentication settings.

**Checking the result.** Success on Update a Credential means HTTP 200 with the updated credential object in the body. In the endpoint's example response, that object has the fields `id`, `type`, `vault_id`, `display_name`, `auth`, `metadata`, `created_at`, `updated_at` and `archived_at`. She looks at `display_name` and `metadata` to confirm her change.